Apart from a license granted to Anthropic, PBC and to those who receive software it distributes, rights in a contribution to the Anthropic Terraform project stay with the person or entity that contributed it. The wording is "You reserve all right, title, and interest in and to Your Contributions", where "You" is the contributor, and it comes from the project's Individual Contributor License Agreement (CLA) v2.2.